A 404 that persists after Text Completions code has been rewritten for the Messages API points at the model ID. Old completions code in Python projects tends to name a model that has been retired, such as a `claude-2.x` or `claude-instant-*` model, and no version of the `anthropic` Python SDK changes that result. The ported `client.messages.create()` call needs a model that is still served, for example `claude-opus-5-6`. Because the prompt text was written for the completions era, it should be checked against whichever model replaces the retired one.